**Q: With Trusted Devices on, is enrolling my laptop's browser once enough to use Remote Control forever, including from my phone?**

No on both counts. When Trusted Devices is on, interacting with a Claude Code Remote Control session takes two things together.

First, the device must be enrolled. Each browser, phone, or desktop app you use for Remote Control enrolls its own credential, so your phone is enrolled separately from your laptop's browser.

Second, your sign-in must be no more than 18 hours old. The exception is a device-bound sign-in that claude.ai accepts: some browsers, such as Chrome, can tie a sign-in to a key stored on the computer, and you can then keep working past 18 hours without confirming presence.